**The one case of a null `workflow_run_id`**

`workflow_run_id` holds a `wrun_…` identifier on the `workflow_run.*` events of Claude Managed Agents (beta), and it is `null` in a single case: a `workflow_run.error` sent when no run was created. A workflow run is the execution of a program that the agent wrote.

| SDK | Field | Empty value |
| --- | --- | --- |
| Python, Rust | `workflow_run_id` | `None` |
| Ruby | `workflow_run_id` | `nil` |
| Java | `workflowRunId` | `Optional.empty()` |
| Go | `WorkflowRunID` | `""` |

PHP names the field `workflowRunID`, and C# names it `WorkflowRunID`.